# A per-user dashboard with no `user.id` to group by

Grouping Claude API spans by `user.id` fails if the OpenTelemetry destination never exports that attribute. Look for companion symptoms: batch requests lack `custom_id`, refusal categories are absent, and no prompts or responses appear even though the destination is set to Full content. Meanwhile, spans from the Anthropic SDK look unchanged. That combination matches how destinations behave for an organization that has a HIPAA or FERPA data-handling restriction with Anthropic, which limits them to metadata in any content mode.